**Comparison: Three product-legal Skills and Their Shared Profile**

After setup, the cold-start-interview skill of Anthropic's product-legal plugin (claude-for-legal repository) has Claude offer a list of what the plugin does best, unless the user already named a concrete first task during the interview. The list covers three commands.

| Command | Input | Result |
|---|---|---|
| `/product-legal:launch-review` | A product requirements document (PRD) | A review memo against the review framework and risk calibration |
| `/product-legal:is-this-a-problem` | A quick Slack question | A triage call: fine / needs a real look / stop |
| `/product-legal:marketing-claims-review` | Marketing copy | A check for claims needing substantiation, comparatives, superlatives and promises the product can't keep |

The practice profile written during setup stands behind these commands. For launch reviews, its Review framework holds the categories checked on every launch. Claude is told to use the company's own, taken from the interview and from past launch reviews (the seed documents), and to offer the launch-review skill's 7-category framework if the company has none.

For copy, the Marketing claims entries record four things: the reviewer (product counsel or a separate marketing legal function), the stance on comparative claims (allowed with substantiation, discouraged or never), what is required before a claim ships, and the claim patterns commonly rejected in the seed documents.

Memos, triage replies, claims analyses and feature risk assessments share one work-product header set by role. Lawyers see `PRIVILEGED & CONFIDENTIAL — ATTORNEY WORK PRODUCT — PREPARED AT THE DIRECTION OF COUNSEL`; non-lawyers see `RESEARCH NOTES — NOT LEGAL ADVICE — REVIEW WITH A LICENSED ATTORNEY BEFORE ACTING`. It is switched off for public FAQs, customer-facing letters and marketing-side communications, and the right marking needs confirming for the jurisdiction and matter before distribution.